The MeetGeek MCP Server, which connects to the API of the MeetGeek.ai meeting assistant, offers eight tools according to its Claude marketplace listing:

- `meetings`
- `meetingDetails`
- `transcript`
- `highlights`
- `summary`
- `insights`
- `teamMeetings`
- `uploadRecording`

Five of the names are single lowercase words. The other three, `meetingDetails`, `teamMeetings` and `uploadRecording`, join two words and capitalize the second.